**Q: I pay for a Claude subscription, yet Claude Code keeps giving me `Request rejected (429)`. What should I check first?**

Find out which credential the session is using:

```text
/status
```

Confirm that the active credential is the one you expect. A stray `ANTHROPIC_API_KEY` in your environment can route requests through a low-tier API key instead of your subscription, so having a subscription does not prove that your requests are using it.

The 429 error itself means that your API provider, gateway, or proxy is limiting requests. If `/status` shows the right credential, look at the active limits in your provider console, or reduce concurrency by running fewer parallel subagents.